Personal finance is a high-trust domain, and Anthropic asked Rocket Money's Chase Adams how his team keeps accuracy high. He named two techniques. Off-topic requests are caught early by distinct classifier fall-throughs, which keeps conversations on the subject of money. Evaluations are run against deterministic results, made possible by structured output, so no model has to grade itself. Both are part of Rowan, the assistant that Rocket Money built on Claude.